**XML tags combined with other prompting techniques**

XML tags structure a Claude prompt, and they can be paired with other prompt engineering techniques. Multishot prompting uses `<examples>` tags. Chain of thought uses `<thinking>` and `<answer>` tags. The evaluation answers in the Claude Cookbook guide "Retrieval augmented generation" (July 2, 2024) say that such combinations create "super-structured, high-performance prompts". A prompt using both techniques could look like this:

```
<examples>
...
</examples>
Reason in <thinking> tags, then reply in <answer> tags.
```